Retrieval-augmented generation (RAG) is the usual method when a large language model such as Claude has to search a collection of documents: relevant material is retrieved and supplied to the model along with the query. A basic RAG setup has limits, though. It might be insufficient when the documents are large, or when retrieving precisely the right information is crucial. Developers building legal summarization on Claude can turn to an advanced variant, summary indexed documents, in those scenarios.